A platform administrator at a logistics company runs several Claude agents as Managed Agents sessions. To track which agent, model and environment each session started with, she keeps a spreadsheet that developers often forget to update.

The OpenTelemetry span for creating a session, `anthropic.sessions.create`, records these details:

* `gen_ai.agent.id` is the ID of the agent that the session was created from.
* `gen_ai.agent.name` is that agent's name.
* `gen_ai.request.model` is that agent's model, which runs the session's primary thread.
* `anthropic.session.environment.id` is the ID of the session's environment.

All four are strings, and she can group her traces by them. One gap affects error reports: on the Anthropic SDK's span, `gen_ai.agent.name` and `gen_ai.request.model` are absent when the request failed. A chart of failed creations grouped by agent name or model would show blanks for those SDK spans.